After a dependency upgrade, Kwame, a site reliability engineer at an online bookshop, inspected outgoing traffic from a TypeScript service. The requests made through Anthropic's client carried tracing headers that nobody on his team remembered adding.

A feature of the google-cloud-sdk package in Anthropic's TypeScript SDK explains them. Version 0.1.0 (2026-10-14) added native OpenTelemetry tracing to the client, and with that support requests also got trace context headers from the global propagator, the app-wide OpenTelemetry component that supplies those headers. The same release made the SDK create spans with a global tracer provider when the app registers one.

If Kwame wants the trace context on these requests, he can leave things as they are. If he prefers to turn tracing off, there are two ways to do it: pass `openTelemetry: false` to the client, or set `ANTHROPIC_OPEN_TELEMETRY=false`.